The change-shipping-profile skill is one of six in Bulk Edit Listings for Etsy, a plugin in the Claude marketplace for Etsy sellers. It moves several Etsy listings to another delivery profile and first shows the rates buyers will pay. The skill is meant for when a seller wants to change shipping, switch the shipping profile or fix postage on many listings.